**Browser sign-in succeeds but the MCP login fails in Claude Code**

A browser sign-in that works, followed by a failure in Claude Code, fits an MCP server whose token endpoint uses `http://` at a non-exempt address on the v2 runtime. The same refusal recurs each time the server's token is refreshed. Look under the server's menu in `/mcp`, or after the prefix `Couldn't complete authentication for "<name>":` in the output of `claude mcp login <name>`, for the non-https token endpoint error:

```text
Refusing to send credentials to non-https token endpoint 'http://192.168.1.50:8123/oauth/token'. OAuth token requests MUST use TLS (localhost / *.localhost / 127.0.0.1 / ::1 are exempt).
```